Where a contract review memo is saved in Anthropic's Commercial Counsel plugin is determined by the House style section of the plugin's CLAUDE.md, which says where work product goes. The memo itself follows the chosen review skill's format and opens with the routing decision. Its contents include a deviation-by-deviation analysis, specific redline language and a named approver. This full memo is the output of the `/commercial-legal:review` skill.